# `client.beta.user_profiles.providers.google.data_controls` (Anthropic Python SDK)

`client.beta.user_profiles.providers.google.data_controls` is a beta resource in the Anthropic Python SDK with two methods. `retrieve(user_profile_id)` sends a GET request and `update(user_profile_id, **params)` sends a POST request. Both target /v1/user_profiles/{user_profile_id}/providers/google/data_controls, and both return a `BetaGoogleManagedDataControls`. The user profile's ID is the first argument of each method, and `update` also accepts request parameters as keyword arguments.

```python
# client is the SDK client
current = client.beta.user_profiles.providers.google.data_controls.retrieve(user_profile_id)
updated = client.beta.user_profiles.providers.google.data_controls.update(user_profile_id, **params)
```